Millennium, the alternative investment management firm, was an early adopter of both Claude and Claude Code. By August 2026, when Anthropic announced that the two companies were co-developing a digital risk analyst, Claude and Claude Code were already used broadly across Millennium. That use ranged from trading desks and engineering to core business functions.